**Briefing: session and media problems in Zoom Video SDK Windows apps**

*What the reference is.* The Zoom plugin, found at `partner-built/zoom-plugin` in Anthropic's knowledge-work-plugins GitHub repository, lets Claude help plan, build and debug Zoom integrations. Its video-sdk skill carries "Common Issues", a quick diagnostic guide for the Zoom Video SDK on Windows.

*Session errors.* These are numbered from 3000. Session_Join_Failed (3001) calls for checking the session name and token, and Session_No_Rights (3002) for checking permissions. Session_Already_In_Progress (3003) requires leaving first, while Session_Reconnecting (3005) requires waiting for the reconnect. Two codes concern passwords: Session_Need_Password (3008) asks for one to be provided, and Session_Password_Wrong (3009) asks for it to be checked.

*No sound.* Missing audio after a join means audio is not connected. The join should use `context.audioOption.connect = false`, and the `onSessionJoin` callback should call `sdk->getAudioHelper()->startAudio()`.

*Black picture.* The guide names an unstarted camera, a wrong HWND (window handle) and a silently failed subscription as causes. The matching fixes are calling `sdk->getVideoHelper()->startVideo()`, confirming that the window is valid and shown with `ShowWindow(hwnd, SW_SHOW)`, and comparing the return value of `subscribeWithView` with `ZoomVideoSDKErrors_Success`.

*Refused subscriptions.* The callback `onVideoCanvasSubscribeFail` reports a reason code. Reason 0 is None. Reason 1 (HasSubscribe1080POr720P) means an HD subscription already exists, and reason 2 (HasSubscribeTwo720P) reflects the cap of two 720p subscriptions. Reason 3 (HasSubscribeExceededLimit) means too many subscriptions, reason 4 (HasSubscribeTwoShare) reflects the cap of two share subscriptions, and reason 5 (HasSubscribeVideo1080POr720PAndOneShare) is a combined limit. Reason 6 is TooFrequentCall.